**`mcp-tunnel-setup` and `mcp-tunnel-cert-renew` pods after a stop**

`mcp-tunnel-setup` pods from a failed setup Job can stay in the cluster after a compromised Claude Enterprise MCP tunnel stack is stopped on Helm, until the stored credentials are deleted. With Argo CD, finished pods of the `mcp-tunnel-cert-renew` CronJob can stay as well. Check what is left:

```bash
kubectl -n mcp-tunnel get pods
```

Any other tunnel pod in the output means that the stop commands have to be run again.